**Stopping an action with bad inputs before it runs**

Missing or invalid inputs are caught before a one-click action executes in the Claude Agent SDK's email-agent demo (anthropics/claude-agent-sdk-demos, TypeScript). Each action template declares its inputs in a JSON schema named `parameterSchema`. If the supplied `params` fail that schema, the Actions Specification (v2) returns a result instead of running the action:

```typescript
return {
  success: false,
  message: `Invalid parameters: ${validation.errors.join(", ")}`
};
```

That branch is taken on `!validation.valid`. The `validation` object comes from the `validateParams` function:

```typescript
const validation = validateParams(params, template.config.parameterSchema);
```